Kenji maintains developer tooling for a university research group on an older Claude Code release. His launch script finishes quickly and leaves a background process behind, yet sessions fail with a timeout.

This matches earlier behavior of the `spawn-runner` hook, which the orchestrator runs to start runners on demand in Claude Code self-hosted environments (public beta on Team and Enterprise plans). Before v2.1.305, a hook that had already exited still reached `--hook-timeout` while a process it started had the hook's stdout or stderr open. In the **Activity** tab, a failed session's spawn error showed `spawn-runner hook timed out after 60000ms` or the hook's last stderr lines. The orchestrator log showed `timed out after 60000ms, sending SIGTERM to process tree`. Kenji should send the background process's output to a file that the hook's user can create:

```bash
your-background-command >> "$HOME/claude-runner.log" 2>&1 &
```